Take a custom tool named `add_ticket_note`, which adds an internal note to a support ticket, in a Claude Managed Agents (beta) session. For one call, your application writes the note and sends the tool's result to the session. For another, it does not run the tool, so no note is written, and the agent gets a tool result stating that the call was denied. The difference between those two calls is their `evaluated_permission` value: `allow` for the first and `deny` for the second.